Scientific work demands provenance: a researcher needs to know why a given citation was picked and how a conclusion was reached. Both are visible to people using the Claude-powered platform from FutureHouse, Anthropic's case study reports. Skarlinski, speaking for FutureHouse, likened its agents to next-generation search tools that explain their reasoning in addition to processing vast amounts of data.